One file on a Docker Compose install of a Claude Enterprise MCP tunnel is worth opening for two different symptoms. If a connector can't be added or shows no tools, confirm that its URL's subdomain is listed under `servers`. If the `doctor` diagnostic reports a `local proxy` failure, confirm that the proxy address, `proxy.url`, reads `http://mcp-proxy:8080`. Both values live in `config/tunnel-client.yaml`.